Async tools change how an agent calls its tools in a Claude Managed Agents (beta) session. When a session has async tools, the agent makes its tool calls from scripts. The shell, where the built-in `bash` tool runs commands, is not limited to one of those scripts: several scripts can use it.